A newly promoted operations director at a biotech company has been asked to bring AI into research and regulatory work, and she wants to know what has to happen before anyone picks a tool.

Anthropic's Enterprise AI Transformation Guide for Life Sciences answers this in Step 1, titled "Lay the foundation." Its premise is that driving AI adoption across a life sciences organization starts with deliberate groundwork. The step covers three tasks. The first is defining an AI strategy around life sciences use cases. The second is building alignment among scientific, regulatory and technical stakeholders. The third is establishing governance that meets Good Practice (GxP), FDA and EU AI Act requirements. For the director, the early work is therefore a strategy, a set of aligned stakeholders and a governance structure.